**Reusing MCP servers from Claude Desktop, Cursor, Cline or VS Code**

Someone who has already set up MCP servers in Claude Desktop, Cursor, Cline or VS Code can bring them into the MCP Inspector without entering them again, because the Inspector understands the config files of those four clients. A server's own MCP Registry `server.json` works as an import source too. Both kinds of import start from **Add Servers** on the Servers screen.